# Worked example: breaking down Claude Code cloud usage on a dashboard

A platform engineer already receives OpenTelemetry data from Claude Code cloud sessions in an Anthropic-hosted environment and wants three dashboard panels: activity per session, the share from Claude Tag, and who triggered the work.

**Panel 1: per session.** No new configuration is needed. Metrics and events from a cloud session carry the standard attributes by default, among them `session.id`, `ccr.session.id` and `organization.id`. The engineer has two session identifiers to pick from:

| Attribute | Meaning |
| - | - |
| `session.id` | Claude Code's own session ID, which `/clear` replaces |
| `ccr.session.id` | Cloud session identifier, equal to `CLAUDE_CODE_REMOTE_SESSION_ID` |

The panel groups on `ccr.session.id`, which is the attribute meant for telling cloud sessions apart. An `organization.id` filter narrows the panel to one organization.

**Panel 2: Claude Tag share.** This panel depends on `app.entrypoint`, which is omitted by default. The engineer adds one variable to the environment's variables, next to the other telemetry keys:

```text
OTEL_METRICS_INCLUDE_ENTRYPOINT=true
```

Metrics and events then include `app.entrypoint`. The panel selects rows whose value is `claude-in-slack`, the value for Claude Tag sessions. Other cloud sessions show values such as `remote`, `remote_desktop` or `remote_mobile`.

**Panel 3: who asked.** A first draft groups Claude Tag data on `user.account_id`. The engineer drops that grouping for channel sessions. In a Claude Tag channel, Claude works as the organization's shared identity, so the `user.*` attributes might not point to the person who tagged Claude. The panel reports Claude Tag activity per `ccr.session.id` instead.